A museum's audio-guide generator installs its packages cleanly on the build server, yet the `anthropic` Python SDK there never advances past a 0.x release. The container image was chosen years ago.

The likely cause is the interpreter. Version 1.x of the SDK requires Python 3.10 or newer, and on Python 3.9 `pip` keeps resolving the last 0.x release. Nothing breaks in that state, but the upgrade cannot happen.

A leftover 3.9 floor can hide in dependency manifests, CI config, `tox.ini`, `noxfile.py`, `.python-version` or a `Dockerfile`. These strings reveal it:

```bash
rg -n -F --hidden -g '!.git' -e 'requires-python' -e 'python_requires' \
  -e 'python-version' -e 'py39' -e '3.9'
```

Raising the floor is a decision for the project's owners. It belongs in its own change, together with the CI matrix update, and should not be slipped in silently.